**Q: If I ask Claude "what's your read?" on something and it quotes numbers, the discernment-nudge skill should add its verify-this questions, right?**

No. The discernment-nudge skill, in Anthropic's anthropics/skills GitHub repository, has Claude append short follow-up questions (the "nudge") to answers that a user may act on, but it tells Claude to skip them when the user asked for an opinion or take. "What do you think about X?" and "what's your read?" are its examples. The answer can still contain data. The skill's reasoning is that the frame is perspective, not authoritative claims, so a nudge to "verify" a take is a category error. In the skill's words, "takes are weighed, not fact-checked."